**Switching organizations removes the cloud sign-in**

Kofi does contract work for two clients, each with Enterprise Admin Console settings for Claude Code in the terminal. After he runs `claude auth login` for the second client, the Google sign-in that he had completed inside Claude Code for the first client is gone.

This is expected. Claude Code deletes the in-app sign-in, whether Google, Workforce Identity, or Entra ID, when `claude auth login` signs in another Claude account or another organization. It does the same when the sign-in to the organization ends. In these cases the sign-in is deleted from the computer without being revoked, unlike `claude auth logout`, which also revokes in-app Google sign-in at Google.

Had Kofi signed in again with the same Claude account to the same organization, the in-app sign-in would have stayed.